Lucía's dashboard code crashed when it tried to loop over the reply to her group-membership request. She had assumed the body would be a plain list of people, and it turned out to be an object.

The Claude API's List RBAC Group Members endpoint (`GET /v1/organizations/rbac_groups/{rbac_group_id}/members`) wraps its results in an object with three top-level fields:

- `data` is an array of `BetaRBACGroupMember` items, the members themselves.
- `has_more` is a boolean.
- `next_page` is a string or null.

Lucía's fix is to loop over `data` and to read `has_more` and `next_page` for paging. Her parser also has to accept null for `next_page`, since a string is not guaranteed. An RBAC Group is a role-based access control group; this beta organization endpoint belongs to the RBAC Groups API, which only Claude Enterprise organizations can use.